**Where the template and scoring method for brand guidelines are defined**

To learn how each part of a set of brand voice guidelines is rated high, medium or low confidence, look in `references/confidence-scoring.md`, which holds the methodology along with its thresholds and examples. For the shape of the finished document, meaning its sections, field definitions and formatting guidance, the full output template is `references/guideline-template.md`. Together they make up the two reference files of the guideline-generation skill in the Brand Voice plugin by Tribe AI.